A script that tries to fetch a web page or pull in a new package will not succeed when Claude runs it server-side on the Claude API. Both attempts need internet access, and the isolated, fully sandboxed container has none. Check a task against the pre-installed Python libraries first, since they are the only ones available to the code execution tool and nothing else can be added at runtime.